**Leaving the desk during a Code Mode session**

Viktor is halfway through a database migration in a Claude Code session that runs in Code Mode. He has to leave his desk, wants to keep up with the session from elsewhere, and would like to try a second approach on the side. He remembers leaving Code Mode for such things in the past.

Claude Code 2.1.339 (December 7, 2026) added three things to Code Mode: Remote Control, `/background` and `/fork`. On that version or later, Viktor can use Remote Control for remote access to the session, and he can type `/background` or `/fork` in Code Mode.

One caution from the same release concerns resuming: a Code Mode session resumed where Code Mode is off usually moves to the ordinary tools for good, instead of being refused.